A home-brewing recipe manager stores a row of tokens for every Claude account login, and its "log out everywhere" job revokes whichever row the database returns first. Some users stay connected afterward.

Which token the job sends decides the outcome. In signing in with Claude (a Beta Service, subject to change), a sign-in with `offline_access` makes a sign-in connection between the person and the app. To end that connection with all of its access and refresh tokens, the revocation request's `token` must be the connection's newest refresh token or the access token that came with it. A token from before the person's latest sign-in with `offline_access` doesn't end the connection.

The app should keep track of the most recent pair for each person, updating it after every sign-in and every refresh, since each refresh replaces the refresh token. The job then revokes from that pair.